**Creating or editing Sanity documents from JSON or Markdown**

Whether the starting material is JSON or Markdown, there is a matching tool for getting it into Sanity from Claude. New documents correspond to `create_documents_from_json` and `create_documents_from_markdown`. Edits to a document correspond to `patch_document_from_json` and `patch_document_from_markdown`. Together these four tools, two operations in two formats each, are part of the Sanity connector listed in the Claude marketplace.